**When MCP added default values to elicitation forms, were other designs considered?**

Yes. Elicitation is the Model Context Protocol feature that lets a tool request information from the user on demand. SEP-1034, a Standards Track proposal created on 2025-07-22 that reached Final status, gave `StringSchema`, `NumberSchema` and `EnumSchema` an optional `default` field, matching what `BooleanSchema` already had. Three alternatives were weighed and turned down. Server-side templates were rejected for adding complexity, a new request type for forms with defaults was rejected because it would fragment the API, and required defaults were rejected because they would break existing implementations. The SEP records the design as accepted, so later protocol changes appear only in the current MCP specification and its changelog.